A long tutoring chat built on the Claude API might need only its recent reasoning, say from the last 3 assistant turns including the one in progress. This argument to the Python SDK's `client.beta.messages.create(...)`, sent with `betas=["context-management-2025-06-27"]`, sets that window:

```python
context_management={
    "edits": [
        {
            "type": "clear_thinking_20251015",
            "keep": {"type": "thinking_turns", "value": 3},
        }
    ]
}
```

The edit enables thinking block clearing, the beta context editing strategy for managing context and prompt caching when earlier turns contain thinking blocks.